**Design note: the `ChatBot` class in a Claude customer support application**

Reading a support prompt says little about how it will perform. Its quality is hard to judge until it runs in a test production setting and has been put through evaluations. For that reason Anthropic's customer support guide assembles a small application from three parts: the prompt, the Anthropic SDK and a Streamlit user interface.

All SDK traffic sits in one Python class, `ChatBot`, in `chatbot.py`. It has two main methods. `generate_message` makes the API request, and `process_user_input` deals with each message that the customer sends. The module calls `load_dotenv()` first, the constructor then builds an `Anthropic()` client, and the running conversation is stored in `session_state.messages`.

```python
from anthropic import Anthropic
from dotenv import load_dotenv
from config import IDENTITY, TOOLS, MODEL, get_quote

load_dotenv()


class ChatBot:
    def __init__(self, session_state):
        self.anthropic = Anthropic()
        self.session_state = session_state

    def generate_message(self, messages, max_tokens):
        try:
            response = self.anthropic.messages.create(
                model=MODEL,
                system=IDENTITY,
                max_tokens=max_tokens,
                messages=messages,
                tools=TOOLS,
            )
            return response
        except Exception as e:
            return {"error": str(e)}
```

Settings come from `config.py`: `IDENTITY` is the system prompt, `TOOLS` holds the tool definitions, `get_quote` is the function that prices a policy, and `MODEL` is `"claude-opus-5-6"`. Callers pass 2048 for `max_tokens`.

A failed request does not raise out of `generate_message`. The exception is caught and turned into a dictionary with an `"error"` key. `process_user_input` can make two requests in one turn, an initial one and a follow-up after a tool has run, and it tests for `"error"` after each. On a hit it returns a string beginning "An error occurred:" followed by the exception text.